**Headless `-p` runs and SDK sessions**

A one-shot `-p` run is a headless mode in which background work is stopped when the run ends. For `/claude-api hillclimb`, the loop that improves a Claude-powered app against a fixed eval, this means the eval must execute in the foreground. An SDK session that stays open is also headless but is handled differently: there the eval is launched in the background just as in an interactive session, through one `Bash` call with `run_in_background: true` and a `timeout` covering the run.